Abhirath Sharma, Manager, TSG Product Management at Bain & Company, commented on Claude for PowerPoint in Anthropic's December 16, 2026 announcement "Advancing Claude for Microsoft 365". He said: "In internal evals, the improvement of Claude for PowerPoint has been clear, with gains in visual craft as well as basic formatting." He added that Bain's consultants saw the change too, "reporting a notable improvement in understanding layout and slides that are closer to production-ready."